**Falling back to an expired MCP cache when the server cannot be reached**

If a Model Context Protocol (MCP) server is down or the network fails just as a client tries to refresh an expired list, the client does not have to give up on the data. It MAY keep serving the cached response even though that response is stale. A response becomes stale once its `ttlMs`, the time-to-live in milliseconds, has run out. The permission to use stale data after a failed re-fetch comes from SEP-2549 (created 2026-04-09, status Final), which is preserved as a historical record of the accepted design.